# Triage log: four route requests for a Claude Enterprise MCP tunnel

A route on a Claude Enterprise MCP tunnel is a single line, `name: scheme://host:port`, that points a name at an internal server. These four requests arrived in one week.

**Request 1, returned for correction.**

```yaml
Build_Logs: http://logs-mcp.example.corp:9000/mcp
```

Route names allow only lowercase letters, digits, and hyphens, and the internal URL takes no path. The corrected line is:

```yaml
build-logs: http://logs-mcp.example.corp:9000
```

The `/mcp` path moves to the custom connector URL, which joins the route name, the tunnel domain from the tunnel's page, and the path: `https://build-logs.abc123.tunnel.anthropic.com/mcp`. This server needs one such connector.

**Request 2, declined.** The MCP server accepts unauthenticated calls. A route exposes each path on its host and port to Claude and to any process that can reach the proxy, so the valid targets are MCP servers that require OAuth and, where sign-in needs it, their authorization server.

**Request 3, accepted with a proxy change.**

```yaml
catalog: https://catalog-mcp.example.corp:8443
```

A private certificate authority (CA) that isn't in the proxy's image signed this server's certificate. The setting `upstream.tls.ca_file` must name a bundle that holds that CA and is mounted in the proxy's container. A bundle is already in use, so the new CA joins it and the existing CAs stay.

**Request 4, waiting on a certificate.** The request is valid, but it targets a tunnel stack whose proxy has a non-wildcard server certificate. That certificate must be renewed with one that also covers the route's new hostname. On a stack with a wildcard certificate, such as the one from the setup component, the hostname would already be covered.